Months ago, the maintainer of a grant-finding assistant for small charities wrote code to restart paused turns by hand, plus a safety check that treats any unusual ending as a broken tool call. After an SDK upgrade, the maintainer asks which parts are still needed.

From `@anthropic-ai/sdk` 0.121.0, the TypeScript tool runner (`client.beta.messages.toolRunner`) resumes a `pause_turn` stop reason itself, a case that concerns server tools. On those versions the hand-written restart can go. The safety check stays, but it must let `pause_turn` through, because a paused turn is not treated as a truncated tool input.

```typescript
class TruncatedToolInput extends Error {}

// per turn of a runner created with stream: true
const message = await messageStream.finalMessage();
const hasToolUse = message.content.some((b) => b.type === "tool_use");
if (hasToolUse && message.stop_reason !== "tool_use" && message.stop_reason !== "pause_turn") {
  throw new TruncatedToolInput(`tool input cut off by ${message.stop_reason}`);
}
```

The automatic resume applies only from 0.121.0 onward.